A backend developer at a travel agency runs a setup script that stores a service key for Claude in Slack and then allows a booking website. The connection times out partway, and she cannot tell whether either step was saved.

She can send both requests again. In the Claude Tag beta organization API, a Bundle is a set of grants attached to Slack channels or workspaces, and her steps are Create Bundle Credential and Create Bundle Domain, the latter adding a rule that allows or blocks a host:

```
POST /v1/organizations/claude_tag/bundles/{bundle_id}/credentials
POST /v1/organizations/claude_tag/bundles/{bundle_id}/domains
```

Either request can be repeated after a timeout or a 5xx error, because the repeat returns 409 if the credential or Bundle Domain was already stored. Create Bundle differs: sending it again creates a second Bundle, so after a timeout or 5xx she should wait briefly and list the Bundles first.